Priya builds a research agent for a market-analysis firm. After dozens of searches its conversation runs to hundreds of thousands of tokens, and her script copes by deleting the oldest messages, which throws away findings along with the clutter.

Server-side compaction in the Claude Messages API fits this problem. When the conversation reaches a threshold that she configures, the API compacts it: a separate model call summarizes the history, and the agent continues from that summary. In the Python SDK (`anthropic` 0.111.0 or later), the Claude Cookbook's agentic search harness uses it through `client.beta.messages` with the beta `compact-2026-01-12`.

```python
context_management = {
    "edits": [{
        "type": "compact_20260112",
        "trigger": {"type": "input_tokens", "value": 200_000},
        "instructions": "Begin by restating the user's original question verbatim.",
    }]
}
```

The default summarization prompt is task-agnostic, so `instructions` is where Priya states what the summary must keep.